A help desk technician at an architecture firm gets a ticket: an employee opens Claude Desktop and sees a **Restart required** prompt, while a colleague gets the sign-in screen of an organization the firm stopped using. The fleet had been moved off the Enterprise Admin Console onto a managed profile.

The profile is missing a key that restricts the deployment mode (or `forceLoginOrgUUID`, for standard Claude Desktop). On Claude Desktop 2.37337.0 or later, such a device normally goes back to the console's configuration at its next launch without asking. When the user's sign-in to that organization has expired, or an administrator removed the user, the app shows the organization's sign-in screen or the **Restart required** prompt instead. The remedy is to put the key in the profile, where it takes effect at the next launch.